**Our Access Transparency log hardly ever gets new events. When Anthropic replaces the ECDSA signing key, will our latest checkpoint stay on the old key until something is appended?**

No. Anthropic reissues every organization's latest checkpoint (the log's signed statement of size and root hash) under the new key, and that includes logs that have not grown. For the Access Transparency log, a beta feature of the Claude Compliance API, replacing the ECDSA key happens on one day, called the switch date. On that date Anthropic begins signing with the new key, publishes the release of the `axt-verify` verification tool that carries the key, and performs the reissue. A quiet log moves to the new key on the same date as a busy one.